Herogen, Delivery Hero's autonomous software delivery agent, changed where engineers interact with software delivery, according to Rodrigue Schäfer, the company's Vice President of Platform. He said that by embedding agentic engineering through Herogen, "we have moved the primary interface to the change request itself," and that this allows engineers to "lead with intent rather than code." He described the aim as "achieving quality as high as possible and going toward zero interactions with developers."